"Introduction to Claude Tag" is a course offered by Claude Academy. It has exactly one quiz, the course quiz, which is listed at 15 minutes and appears under the heading "Check your understanding". The quiz comes directly after the final lesson, "Review your team's habits". Once the quiz is behind them, learners reach the last item in the course, a completion badge.